**Worked example: giving a research agent a new tool at turn 30**

A research agent has run for thirty turns on a Claude API message thread. Message threads are a beta feature in which the server keeps the conversation and each continue request names the previous response `id`. The agent runs on a model with preserved thinking, so its history contains `thinking` and `redacted_thinking` blocks. The developer now wants to add a citation lookup tool.

*First attempt.* The developer adds `tools` to the next continue request and receives a 400 error. `tools` and `system` are create-only fields: they belong on the create request, together with any `cache_control` breakpoints on them, and a continue request may not contain them at all, not even as `null`.

*Second attempt.* Changing a create-only field, or a fixed field such as `model` or `tool_choice`, takes a new thread. The developer sends the full conversation from the application's own copy, the system prompt, the longer tool list, and `"thread": {"type": "create"}`. This request can fail too, with a "bound to a different conversation" 400 error. On a model with preserved thinking, a change to `system` or `tools` invalidates the existing `thinking` and `redacted_thinking` blocks.

*Third attempt.* The developer removes those blocks from the history and sends the create request again, which avoids that error. The model now answers without that earlier reasoning. The invalid blocks must also stay out of any later replay of the conversation.

*Afterwards.* The agent continues from the `id` of the new create response, and from each newer `id` after that. A thread is append-only and every response `id` can be continued one time, so the latest `id` is always the one to use. Had the developer wanted to rewrite turn 12 or branch from it, the route would again have been a new create request.